**I assume I have to pass a tab ID on every `screenshot` or `read_network` call. Correct?**

No. In the Claude Messages API's browser toolset, both tools have just one input, `tab_id`, and it is optional. It can be a string or null, and it names the tab to act on. When it is left out, the tool acts on the active tab.

An empty input object is therefore enough to target the active tab:

```json
{}
```

Supply `tab_id` when the screenshot should be captured from, or the network requests read from, some other tab. The input types are `BrowserScreenshotInput` for `screenshot` and `BrowserReadNetworkInput` for `read_network`.